The code map template, from the playground skill in Anthropic's Playground plugin, assigns a control to each decision a user makes while exploring an architecture diagram. The system view uses preset buttons, such as Full System, Chat Flow, Data Flow and Agent System. Visible layers use checkboxes, for example Client, Server, SDK, Data and External. Connection types use checkboxes with color indicators. Component feedback goes through a click-to-comment modal containing a textarea, and the zoom level is set with +/−/reset buttons that scale the SVG.